**I'm sketching a table to hold the daily artifact stats before I call anything. What does the response look like?**

The Claude API's beta Get Artifact Activity endpoint, `GET /v1/organizations/analytics/artifacts`, responds with two top-level fields. `data` is an array of `BetaAnalyticsArtifactActivity` rows, and `next_page` is a string or null. This example 200 response uses placeholder values:

```json
{
  "data": [
    {
      "artifact_type": "artifact_type",
      "artifacts_created_count": 0,
      "distinct_user_count": 0,
      "is_shared": true,
      "published_artifacts_created_count": 0,
      "product": "product",
      "rbac_group_id": "rbac_group_id",
      "rbac_group_name": "rbac_group_name",
      "user_id": "user_id"
    }
  ],
  "next_page": "next_page"
}
```

The example row has nine fields. Three are counts (`artifacts_created_count`, `distinct_user_count`, `published_artifacts_created_count`), and the other six are `artifact_type`, `is_shared`, `product`, `rbac_group_id`, `rbac_group_name` and `user_id`. `next_page` is the cursor for grouped queries and stays null for ungrouped ones.